**The 4D framework applied to teaching materials**

Lesson 4 of Claude Academy's AI Fluency for Educators course is titled "Applying AI Fluency to learning materials and assignments." It teaches educators to build the materials students work with, from lecture slides to assessments, together with an AI assistant. The work is organized by the 4D framework: Delegation, Description, Discernment and Diligence.

*Delegation* comes down to understanding which materials you need and why you need them. It draws on your problem awareness and your platform understanding. The lesson notes that different materials call for different delegation strategies.

*Description* starts from the course context you have already established with the AI, then adds the specific requirements of the material at hand. Established context makes each new workflow better than starting fresh.

*Discernment* provides systematic quality control, and it pairs with Description in the Description-Discernment loop. An educator in this loop does more than accept or reject a suggestion. They explain why it works or does not work for their particular students, and the material improves through that iteration.

*Diligence* covers four responsibilities: protecting sensitive data, verifying accuracy, checking for bias, and creating transparency about the role AI played.

After Lesson 4, the next lesson offers a short quiz that earns a completion badge. Two other courses continue the subject. AI Fluency: Framework & Foundations gives extended practice with the 4Ds across all contexts and awards its own completion badge. Teaching AI Fluency is meant for educators who want to bring AI Fluency to their students.